Everything at a regional ferry operator runs on Azure, including its keys. The company has a timetable bot on Claude Platform, and its office staff use Claude Enterprise. A developer has budgeted time to open an account with a second cloud, guessing that Anthropic would only accept a key from there.

That extra account isn't needed. With customer-managed encryption keys (CMEK), Anthropic encrypts certain data at rest using a key the customer creates and controls, and both Claude Platform and Claude Enterprise organizations may keep that key in AWS KMS, Google Cloud KMS, or Azure Key Vault. The ferry operator can create its key in Azure Key Vault and follow the Azure Key Vault setup.

The choice deserves thought beforehand, since an attached key can't be removed or replaced. CMEK is optional, and eligible organizations enable it through their Anthropic account team.